Before a human examines an incident on Vega's cyber defense platform, a hypothesis has been formed, evidence collected, and an explainable conclusion drafted along with recommended next actions. That is the job of investigation skills. Earlier in the sequence, triage skills determine whether an alert becomes an incident, with the reasoning attached; afterward, optimization skills feed approved verdicts back into the detection. Every change requires an engineer's sign-off. Together these three skill types form the loop of Vega's detection skills, in which engineers codify how a detection should be handled.